A table wider than its card can scroll sideways when its wrapper has `overflow-x: auto`, which is the setting on `.table-section` in Anthropic's `/build-dashboard` skill from the Data Analyst plugin. Column headings stay on one line through `white-space: nowrap`, appear in uppercase, and have `user-select: none`. The highlight color on hover, #f8f9fa, is the same for headings and for body rows. The table itself is `.data-table`, given `width: 100%` and `border-collapse: collapse`.

```css
.data-table thead th:hover {
    color: var(--text-primary);
    background: #f8f9fa;
}

.data-table tbody tr:hover {
    background: #f8f9fa;
}
```